**Need a working curl for memory store version history on the Claude API. Just the command, please.**

This calls the beta List Memory Versions endpoint:

```bash
curl https://api.anthropic.com/v1/memory_stores/$MEMORY_STORE_ID/memory_versions \
    -H 'anthropic-version: 2026-10-21' \
    -H 'anthropic-beta: agent-memory-2026-07-22' \
    -H "Authorization: Bearer $ANTHROPIC_API_KEY"
```

Set `MEMORY_STORE_ID` to the store's `memstore_...` ID and `ANTHROPIC_API_KEY` to your API key. The key travels as a bearer token in the `Authorization` header. The other two headers name the API version and the agent memory beta. With no query parameters, the GET request returns the first page, holding up to 20 versions (the default `limit`), with the newest at the top.